Each connection that Anthropic's product-legal plugin uses has a defined fallback. If Slack is missing, triage replies appear inline rather than being posted. Lacking Drive or SharePoint, the plugin saves review memos locally and seed-document pulls are done by hand. With no Jira, Linear or Asana launch tracker, the user supplies PRDs (product requirements documents) by pasting or linking them per review. These three fallbacks are recorded in the "Available integrations" table of the Product Counsel Practice Profile.